**Q: I'm new to this plugin. What's the "red lines" question in the ai-governance-legal setup, and does my answer actually change anything later?**

A red line is an AI use case your company would refuse outright. The cold-start interview for the ai-governance-legal plugin, in Anthropic's claude-for-legal repository, asks: "What's the use case that's an automatic no — the thing someone could propose and you'd stop them immediately without needing to think about it?"

Your answer feeds the plugin's /use-case-triage skill. That skill checks a proposed AI use case against your red lines before doing anything else, and it flags anything on the list as an automatic stop.